"Test a Telemetry Destination", a beta operation of the Claude API, sends one test span to a registered OpenTelemetry destination and leaves the destination as it was. Its configuration, its `state` (enabled or disabled) and its `delivery_health` (the most recent recorded delivery results) do not change. The operation also works on a disabled destination.

```
POST /v1/organizations/telemetry_destinations/{destination_id}/test
```